`workflow_run_id` ties a session thread to the workflow run that created it in Claude Managed Agents (beta). A workflow run is the execution of a program the agent wrote to run many agents. The field holds the run's ID in two places: on the thread itself and on the `session.thread_created` event that announces the thread. For a thread outside any run, the field is `null` in both places (`None` in the Python SDK, `""` in the Go SDK, where the field is `WorkflowRunID`).